**Why breakdown-to-next-report forbids transforming the downtime record**

The breakdown-to-next-report skill in the Claude for Manufacturing plugin allows no transformation when a downtime record passes from `breakdown-diagnosis` to `daily-production-report`. Its reasoning starts from the report, which already reads downtime events from the MES (manufacturing execution system) or historian export. A record that arrives from a diagnosis is therefore a row in that same log, not a separate feed. Differing shapes would force the report to reconcile them, and the skill says a reconciliation step between two sources of downtime is exactly how a stoppage gets counted twice or dropped.